**Just checking before I connect: Claude sees only the Savri sites my own account can already open, not anything beyond that?**

Correct, according to Savri's listing in the Claude marketplace. Through the Savri Claude Connector, Claude accesses only the sites that you already have access to in Savri, the web analytics platform. The listing adds a second control: scopes, meaning the permissions you give the connector, are split into read and write, and the two are granted separately at consent time. Permission to read traffic data is therefore distinct from permission to write. The connector also includes tools that create or delete conversion goals and funnels.